**Bug report from QA: "Claude API call succeeded, answer box is blank." Another ticket says the text quits mid-sentence. Could these have one cause?**

They could. Both symptoms fit a refusal. The Claude API runs safety classifiers, which are checks applied to requests and to responses. When a classifier declines a request, you still receive a normal response, but it carries either no answer (your blank box) or just part of one (your cut-off text).

Have QA capture the raw response for each ticket and look at `stop_reason`. A value of `refusal` confirms it:

```json
"stop_reason": "refusal"
```

The `stop_details` object in the same response explains the refusal. Your app has to detect this case itself, and it can usually get an answer by sending the request to another model.